Keeping earlier reasoning through a model switch depends on which Claude Opus version is involved, and the two versions work in opposite directions with Claude Fable 5.2. Reasoning survives going from Claude Opus 5.5 into Claude Fable 5.2 but is lost going back. With Claude Opus 5.6 the pattern flips: leaving Claude Fable 5.2 for it keeps the reasoning, while arriving from it loses the reasoning, with no error. What carries over or gets dropped is the conversation's thinking blocks. Let a Claude Opus 5.6 conversation end on Claude Opus 5.6 when it relies on them.